What remote MCP servers add to the Claude API is reach. Each one provides remote access to various services and tools, with the MCP protocol as the means of access. The result is a wider set of capabilities, both for the developers who build on Claude and for the end users of what they build. Companies deploy the servers, and developers attach them by using the Anthropic MCP connector API.